A publishing script at a language school uploads a lesson-planning plugin and gets `400`. The error handler looks for a machine-readable code and finds none. The developer fixes the problem named in the text, resends, and is refused for a different one.

This is expected behavior for create-plugin and create-version uploads in the Plugins API for Claude Enterprise organizations: `POST /v1/organizations/plugins` and `POST /v1/organizations/plugins/{plugin_id}/versions`. A refusal for breaking an upload requirement returns `400` without an `error_code`, and no plugin or version is stored, unless the particular rule says otherwise (a body over 200 MB returns `413`, for example). The `message` explains what is wrong but might not list every problem.

The script should log `message` in full and allow for several rounds of fixes. A local lint step cannot replace that handling, because the server makes further checks and can refuse an upload that follows every documented rule.